`authorization: Bearer` is the HTTP header that carries an `org:admin` OAuth token on Anthropic's Admin API, the organization management API. The same header can also carry an API key, which the API accepts there or in `x-api-key`. Anthropic SDK and `ant` CLI releases that send API version `2026-10-21` use the bearer form for API keys.

```
authorization: Bearer <org:admin token or API key>
x-api-key: <API key>
```